**My custom hillclimb adapter types a variant's `model` as a plain string. One variant is one model, right?**

Not always. In the `hillclimb/v2` schema for hillclimb eval reports, the field is declared like this:

```ts
model?: string | string[]
```

It records the distinct `row.model` values found across the variant's rows. If every row has the same value, there is one model to record. If the rows carry several, the field lists each distinct value, and `report.html` shows a "mixed" chip on that variant. Since the adapter is the code that reads your run directory and produces `state.json`, it should collect the unique `row.model` values per variant and allow for an array. The field is optional.